If users of a Claude app should be able to read how the model reasoned, progress updates are the wrong tool. Those notes between tool calls contain no reasoning, and their beta Messages API setting (`thinking.display: "updates"`) leaves the reasoning blocks empty. Show a summary of the thinking in that case. A different need is a status line that appears while Claude is still thinking, as opposed to between tool calls. The Claude Platform feature for that need is thinking titles.